After deploying the Modal demo from anthropics/claude-quickstarts, Ingrid, a QA tester, wants proof that a session really starts a Sandbox. She needs the agent and environment IDs first.

`ant apply` recorded them in `claude-lock.json`, keyed by the file that declares each resource. From the `modal` directory she runs:

```sh
lock=../webhook-demo/claude-lock.json
agent=$(jq -r '.resources["./agents/webhook-demo.md"].id' "$lock")
environment=$(jq -r '.resources["./environments/webhook-demo.yaml"].id' "$lock")
ant beta:sessions create --agent "$agent" --environment-id "$environment" \
  --initial-event '{type: user.message, content: [{type: text, text: "Which tools do you have? Try each one."}]}'
modal app logs self-hosted-sandboxes
```

The second lookup returns the `env_...` ID. The app logs show `[webhook]` lines, including one ending `sandbox=sb-... (created)`. The Sandbox's own `[runner]` output appears separately, in the Modal dashboard under Apps -> self-hosted-sandboxes -> Sandboxes.